**Q: What do contributors have to vouch for about authorship and third-party restrictions under the claude-code-playground CLA?**

Two things, under section 5 (Original Creation) of the claude-code-playground Individual Contributor License Agreement v2.2 with Anthropic, PBC. First, each contribution is your original creation; submissions on behalf of others are handled under section 7, Third-Party Work. Second, your submissions include complete details of any third-party license or other restriction associated with any part of your contributions, including but not limited to related patents and trademarks. That disclosure duty covers the licenses and restrictions of which you are personally aware.